A regulatory affairs director has finished a month of preparation for an AI pilot. Her team proposes practicing on dummy documents for a while longer, and she must decide whether that is the right next step.

The 90-day pilot roadmap in Anthropic's Enterprise AI Transformation Guide for Life Sciences moves the pilot into real work during Days 31–60, the phase called "Prove." With the first month's scaffolding in place, the pilot runs inside actual studies and submissions rather than sandboxes. One condition applies throughout: every output gets human review.

Her team also tracks metrics weekly. It reviews adoption, efficiency and quality numbers as they come in, so that it catches friction while there is still time to fix it.